**How do I know my Claude Code conversation has gotten too long?**

*New user here. I've heard Claude can only hold so much of a conversation at once. Does Claude Code actually tell me when I've gone over, or when compacting didn't work?*

It signals both. The amount Claude can hold is called the context window, and Claude Code 2.1.216 (July 20, 2026) made the `/context` command show an explicit warning when the conversation exceeds it. That release also changed how a failed `/compact` appears: a compaction that fails is displayed as an error. So run `/context` when you suspect the conversation is over the limit, and treat an error after `/compact` as a sign that the compaction did not succeed.